**`mcp-tunnel/hello_server.py` and its `hello` tool**

`mcp-tunnel/hello_server.py` is an optional Python MCP server for trying out MCP tunnels on Claude Platform (research preview). It offers one tool, `hello`, over streamable HTTP on port 9000. The `hello-mcp` compose service runs it on `python:3.13-slim` with `working_dir: /app`, using the command `sh -c "pip install --quiet mcp && python hello_server.py"`.

```python
from mcp.server import MCPServer

mcp = MCPServer("hello-server")


@mcp.tool()
def hello(name: str = "world") -> str:
    """Say hello to someone."""
    return f"Hello, {name}!"


if __name__ == "__main__":
    mcp.run(transport="streamable-http", host="0.0.0.0", port=9000, stateless_http=True)
```